# Decision guide: which Notion parent fits the object?

A `parent` in the Notion API says where an object lives. The questions below match common placements to the parent shapes given in the Notion API reference of the notion-api skill, part of Anthropic's claude-tag-plugins repository.

**Is the object a row in a database?** Rows are pages that belong to a data source, the part of a database that owns a schema and rows. Row creation through `POST /pages` uses this parent:

```json
{"type": "data_source_id", "data_source_id": "..."}
```

**Does it sit inside a page?** Both a sub-page and an inline database have a page as their parent:

```json
{"type": "page_id", "page_id": "..."}
```

A sub-page is created with `POST /pages` and a `page_id` parent. A database is created with `POST /databases`, whose body includes `parent:{page_id}`.

**Is it a block beneath another block?** Nested blocks carry the ID of the block above them:

```json
{"type": "block_id", "block_id": "..."}
```

Blocks are appended with `PATCH /blocks/{id}/children`, which accepts at most 100 of them.

**Should it be at the top level?** The API offers no way to create it there. Top-level objects are marked with the parent below, which is read-only:

```json
{"type": "workspace", "workspace": true}
```

In short, a row calls for `data_source_id`, a sub-page or inline database calls for `page_id`, a nested block has `block_id`, and `workspace` can be read but not used for creation.